Claude Code 0.2.30 made two changes to Anthropic's agentic coding tool for the terminal. It added an ANSI color theme for better terminal compatibility. It also began storing API keys in the macOS Keychain. The API key change was marked as Mac-only, while the entry for the color theme carried no such platform label.